A garden supply company keeps its products in a spreadsheet, and Noor, the freelancer rebuilding its website on Agility CMS, dreads retyping every row. She also has a content spec to implement and a landing page brief waiting.

The listing for the Agility CMS MCP server in the Claude marketplace suggests several jobs for this connector, which lets AI assistants work in Agility through natural language. Migrating spreadsheets into product catalogs is one. Scaffolding content models from a spec and composing landing pages from a brief are two more that match Noor's list. The listing also proposes auditing cross-locale content, generating TypeScript types from a schema, and building a Next.js site with its content models in a single conversation. Noor could start from the spec to set up the models and then move the spreadsheet into a catalog.